**When a slow conversation speeds up**

Suppose replies that were far apart start arriving quickly, and hour-long cache writes no longer seem worth their higher price. The history already cached is not lost by changing course. Anthropic's October 2026 Messages API measurements on Claude Sonnet 5.5, Claude Haiku 5.5, Claude Fable 5.1 and Claude Opus 5.5 showed everything being read and only the fresh turn being written after moving from the 1-hour to the 5-minute prompt cache duration.